**`createdFiles` and `deletedFiles` in `bashEditDiff`**

`createdFiles` and `deletedFiles` are arrays in `tool_response.bashEditDiff`, the public beta record of a Bash command's file changes that Claude Code passes to `PostToolUse` hooks. They contain the paths from `changedFiles` (the absolute paths the command changed) that Claude Code can tell were created or deleted, for example `["/path/to/src/new.ts"]`. Each field is absent when empty. Both require Claude Code v2.1.335 or later.